Why would a role that can create, list, read, update and delete Claude Managed Agents webhooks on Claude Platform on AWS be unable to give one of them a new signing secret? Its policy has five webhook actions (`CreateWebhook`, `ListWebhooks`, `GetWebhook`, `UpdateWebhook`, `DeleteWebhook`), and `POST /v1/webhooks/{id}/regenerate_signing_secret` maps to none of them. That route, which CloudTrail logs as a Management event, has an AWS IAM action of its own. The missing permission is `RotateWebhookSecret`, in the `aws-external-anthropic` namespace.